`/v1/organizations/usage_report/messages` and `/v1/organizations/cost_report` are the two endpoints of the Usage and Cost API on Claude Platform. The first reports usage and the second reports cost. Anthropic classifies this API as legacy but supports it for Claude Console organizations. Claude Enterprise (claude.ai) organizations cannot call either endpoint. New integrations should be built on the Usage and Cost Analytics API, which is in beta.